SageMaker AI is a plugin listed in the Claude plugin marketplace on claude.com. According to its listing, the plugin helps users build, train, and deploy AI models. It does this by bringing deep AWS expertise in AI/ML (artificial intelligence and machine learning) directly into the user's coding assistants. The listing describes its scope as "covering the surface area of Amazon SageMaker AI," the service whose name the plugin shares.